Exactly one toolset per server is the rule in Claude's MCP connector (beta), the Messages API feature for calling tools on remote MCP servers. A server with no toolset breaks it, and so does a server with two. The link is made by name rather than by URL. A server declared as `{"type": "url", "url": "https://example/sse", "name": "example-mcp"}` in `mcp_servers` is paired with `{"type": "mcp_toolset", "mcp_server_name": "example-mcp"}` in `tools`. Renaming the server therefore means updating the toolset's `mcp_server_name` as well.